An analyst keeps a spreadsheet where she estimates what share of a session's input came from cache. Claude Code v2.1.251 or later already computes that for the main conversation and passes it to her status line script as `prompt_cache.hit_ratio` in the JSON on stdin. The value is cache read tokens as a fraction of all input tokens this session, from 0 to 1. Its denominator counts cache reads, cache writes, and uncached input, so her spreadsheet matches only if it includes all three. To display a percentage she multiplies by 100, turning 0.91 into 91:

```bash
input=$(cat)
echo "$input" | jq -r '.prompt_cache.hit_ratio // empty | "hits: \(. * 100 | round)%"'
```

The field is `null` while those token counts are all zero, and `// empty` handles that case.